**`user-profiles-billing-2026-10-01` and `anthropic-user-profile-id` together**

`user-profiles-billing-2026-10-01` (the beta header) and `anthropic-user-profile-id` are both required on a Claude API request that sets `bill_to: "user_profile"` in `billing_policy` without using the customer's access token. This applies to Claude Platform linked billing, a beta feature. The second header carries the paying customer's user profile ID:

```
anthropic-user-profile-id: <customer's user profile ID>
```

Each omission fails differently. No beta header gives a `400 invalid_request_error` with no error code, and no profile header gives 400 `user_profile_required`.